The transport layer of the Model Context Protocol (MCP) defines the communication mechanisms and channels that enable data exchange between MCP clients and MCP servers. It covers transport-specific connection establishment, message framing and authorization. Conceptually it is the outer of the two MCP layers, with the JSON-RPC based data layer as the inner one.